A customer of a small invoicing product is about to sign a long contract and asks how long the model behind the line-item categorizer will stay available. The developer uses Claude Haiku 4.5 for that feature and two other Claude models elsewhere, and he has been tracking their status from memory.

One page covers all three. The Model deprecations page, at https://platform.claude.com/docs/en/about-claude/model-deprecations, records the lifecycle status and retirement commitment of every Claude model. It is where to check how long a legacy model remains available.

For Claude Haiku 4.5, the status is active (legacy), and retirement will come not sooner than October 15, 2026. That wording gives the earliest possible date and does not fix the day, so he should quote it exactly. Claude Haiku 5.5 is the current Haiku model to consider migrating to.